Zero operator access is a property of Claude in Amazon Bedrock, the service that offers Claude's Messages API on the `bedrock-mantle` endpoint. The term means that Anthropic personnel have no access to the inference infrastructure. That infrastructure is managed by AWS. As a result, a developer can build a sensitive application that lives entirely inside the AWS security boundary while still sending Messages API requests.